**Q: One agent in my workflow run writes a notes file. Can a later agent open it, or is data only shared through return values? (Claude Managed Agents)**

A later agent can work with that file. All agents in a workflow run (beta) use the same files in the session's sandbox, even though each agent has its own session thread.

Return values are the second channel. Every agent returns its result to the workflow program, which the session's agent wrote to coordinate the run, and the program can pass that result to another agent. As an example, three agents read contracts in a first phase, and an agent in the second phase reconciles the findings that those three returned.